**Granting short video work and design system editing**

A member of a Claude Enterprise organization who wants to produce a short motion piece that plays in place and exports as video needs Motion in one of their custom roles. A member whose job includes building or changing design systems needs a different capability, named Design systems, which covers both creating and editing them. These role settings take effect for members whose role is "Custom"; those with the User, Admin, or Owner role get permissions from that role directly.